An offboarding tool at an architecture firm cleans up after departed employees. It must remove a plugin that a former designer made, along with an obsolete plugin that comes from the firm's Git repository. The first removal succeeds and the second returns `400`.

The marketplace type explains the difference. In the Claude Enterprise Plugins API, `DELETE /v1/organizations/plugins/{plugin_id}` works on any plugin in a `manual` marketplace. That includes a member's own plugin, even if the member has since left the organization.

A plugin in a marketplace synchronized from Git cannot be deleted this way, and the request returns `400`. For that plugin, the developer removes it from the repository, or removes the marketplace in claude.ai. The delete call requires the `write:plugins` scope, and its result is permanent.